To learn how a particular Claude Code mod (a plugin with a hooks module) in the anthropics/claude-code-playground repository was built, read the README inside that mod's own folder. These READMEs are written from a shared template, `_template/README.md`. The folder holding the README is itself the whole plugin, since the layout gives each mod a folder of its own under `claude-code/mods/`.